**Q: I work at a billing company that handles patient data for several hospitals. We aren't a hospital ourselves, so is Claude's HIPAA-ready Enterprise offering even meant for us?**

Yes. The HIPAA-ready Claude Enterprise offering targets HIPAA-covered entities and their business associates alike. That includes healthcare providers such as hospitals, clinics, and physicians; health plans and insurers; healthcare data processors; business associates that handle protected health information (PHI) on behalf of covered entities; and other HIPAA-regulated entities.

One question settles it: will your organization process PHI through Claude? If so, you need the HIPAA-ready offering with a Business Associate Agreement (BAA). It is available on Enterprise plans only.